**I'm building my own interface around Claude Code. Can a hook supply the user's reply so the built-in prompt never shows?**

Yes, for tools that require user interaction, such as `AskUserQuestion` and `ExitPlanMode`. Write a `PreToolUse` hook that:

1. Reads the tool's input from stdin.
2. Gathers the answer in your own UI.
3. Returns `permissionDecision: "allow"` along with `updatedInput` containing the answer.

With both fields present, the tool runs without prompting.

One kind of tool resists this. If an MCP server marks a tool with `_meta["anthropic/requiresUserInteraction"]`, a hook that allows the call can't bypass that tool's approval prompt, whether or not it includes `updatedInput`.